# Design note: memory store layout for a coding assistant on Claude Managed Agents

**Context.** We are building a coding assistant on Claude Managed Agents. Sessions start with fresh context, so we use memory stores (beta) to carry preferences and project conventions from one session to the next.

**Constraint.** The cap is 10,000 memories per store. At the cap, nothing new can be added, whether through `POST /v1/memory_stores/{memory_store_id}/memories` or through the agent writing a file to an unmapped path. Existing memories stay readable and editable, but the assistant could not record new entries.

**Rejected option.** One general-purpose store would put every user and project under a single 10,000-memory limit.

**Decision.** We use smaller purpose-built stores, since each one gets its own limit and is less likely to fill.

| Store | Contents | Access in ordinary sessions |
| --- | --- | --- |
| One for each user | Personal preferences | `read_write` |
| Shared domain knowledge | Reference material | `read_only` |
| Project context | Conventions and prior mistakes | `read_write` only for sessions that add memories |

**Access rationale.** A session that merely consults shared reference material has no need for `read_write`. Granting it only to sessions that really create memories leaves a short list of writers to inspect when a store grows.

**Growth plan.** A long-running project's store may expand past its useful scope. In that case we create a fresh store for new content and attach the older one as `read_only`. The agent keeps reading both stores, and its writes land in the new one alone.

**Platform check.** On Claude Platform on AWS and on Claude Models on Google Cloud (Anthropic managed), sessions on self-hosted environments can't use memory stores.